Data written to a Claude Enterprise organization falls under your customer-managed encryption key (CMEK) from the time the key is added, which is a permanent change. After you click **Add** in claude.ai, the check may need as much as 30 seconds. A failure shows **The encryption key couldn't be added.**, and the response is to track down the cause and try again. Success is followed by clicking **Done**, and the message that signals it is **Encryption key configured.**